A tax preparation startup freezes its code before the busy season in late January. While drawing up the freeze calendar in December 2026, an engineer notices that the document-explainer feature calls `claude-opus-4-5` on the Claude API and asks whether it can be left untouched until spring.

It cannot. On November 23, 2026, Anthropic announced the deprecation of Claude Opus 4.5, covering both IDs, `claude-opus-4-5-20251101` and `claude-opus-4-5`. Retirement on the Claude API was scheduled for January 22, 2027, which lands inside the startup's freeze.

Anthropic recommended migrating to Claude Opus 5.5, so the engineer schedules the switch and its testing before the freeze starts, and searches the codebase for both IDs. The January 22 date is for the Claude API. For any traffic sent through another platform, the Model deprecations page lists which dates apply.